**Q: I'm new to this. Once the release-notes skill has my git history, what is Claude supposed to do with it?**

Claude gets four instructions. The `release-notes` skill is an example in the skills reference of the claude-code-setup plugin for Claude Code, and it works from the commits made since the last git tag. After listing those commits, its SKILL.md file says:

```
Generate release notes:
1. Group commits by type (feat, fix, docs, etc.)
2. Write user-friendly descriptions
3. Highlight breaking changes
4. Format as markdown
```

The commits are first sorted by type, with feat, fix and docs named as sample types. Claude then describes the changes in user-friendly wording, calls attention to any breaking changes, and delivers the finished notes in markdown.